**Q: My instinct is that submitting a separate job for every binder candidate would be wasteful, so I should group them. Does binder-gauntlet agree?**

It does. The batching rule in the binder-gauntlet step catalogue, part of Anthropic's life-sciences repository, is one tool run (or one cluster job) per tool per batch, and never one per candidate.

Two reasons are given. Loading a model takes longer than scoring one more complex, so launching a tool per candidate repeats the slower part each time. On a cluster, every job also pays for scheduling and for image start-up. The catalogue suggests batches of 50–200 candidates as a good unit of work.